Removing a duplicate vendor charge or finally matching a settlement during a month-end close can shift the cash forecast that follows. For findings of that kind, Anthropic's small-business plugin instructs Claude to point out how the refreshed forecast differs from last month's. The instruction applies when the close turned up something that moves the forecast, and it appears in the forecasting step of the close-month skill.